Picture a workflow in which claude-sonnet-5-6 calls tool after tool, makes a series of decisions, and only then delivers its output for a person to answer. If each run has a known ceiling on cost or latency, if the model should manage its own token spend over the long task, or if it should summarize findings near its limit rather than stop mid-action, the Claude API has a matching feature. It is the task budget, currently in beta with the header `task-budgets-2026-03-13`.